**Questions and answers on TAMKO's approach to AI**

The answers summarize what David Humphreys, Chairman and CEO of roofing manufacturer TAMKO Building Products, told Anthropic.

**Why did a shingle maker take to generative AI?**
Humphreys said it fit how TAMKO already ran. The company's culture had long been built on W. Edwards Deming's quality teachings and Six Sigma, both of which treat variation as the enemy in manufacturing and data as the means of fighting it. He ranked generative AI as the strongest tool against variation TAMKO has had.

**Does TAMKO focus on office productivity?**
No. Humphreys holds that AI's real value lies in improving the processes that run the business, not in writing emails or summarizing reports. TAMKO selected the four levers with the biggest payback: reliability, inventory, R&D and pricing. Pricing was the one it planned to tackle next.

**What does Claude do for a TAMKO plant leader each day?**
According to Humphreys, Claude reads process data together with the notes that operators and technicians type up during each shift. It sorts out the alarms that actually matter and gives each plant leader the top three issues every morning.

**Has Claude sped up any long-standing analysis?**
TAMKO had wanted for years to know how long each equipment component typically lasts before it fails. Humphreys said Claude worked this out in about 24 hours, where outside help would have needed months.

**What role does Claude play in product development?**
It acts as a thought partner. For HailGuard, TAMKO's newest shingle, the team weighed two and a half times as many raw materials as for the product it replaces, tried 50 percent more formulations and cut the development cycle in half.